**We're setting up Claude at our nonprofit. I figured we'd work out how to measure success after people have used it for a few months. Is that fine?**

Do it earlier. In a Claude for nonprofits rollout, defining success metrics is a recommended action of the Foundation phase, the first phase, which comes before the Activation phase brings in your first users. Admins define those metrics with two tools: the usage analytics dashboard and surveys. Foundation is also when you plan your change management strategy and attach success criteria to it. If you want a starting point for that plan, the "Driving adoption at your organization" course includes customizable templates for change management.